Half of a logistics company's machines report successful security sensor installs from Claude's virtual machine, and the other half report only failures or nothing. Mei, the desktop administrator, notices that the quiet half runs an older Claude Desktop build and wonders whether to raise the logging level.

The setting involved is `otlpDesktopLogLevel`, which affects what Claude Desktop sends to her OpenTelemetry collector. The collector receives both EDR (endpoint detection and response) install events, `lam_vm_edr_extension_install_completed` and `lam_vm_edr_extension_install_failed`, at every level except `off`. That includes the default, `error`.

Older builds are the exception: before Claude Desktop 5.1231.0, the completed event needs the level `info` or `debug`. For those machines, Mei either sets `otlpDesktopLogLevel` to `info` or `debug` or updates them to 5.1231.0 or later, where the default level is enough.